The maker of a board-game rules assistant on the Claude API keeps a long rulebook in the cached start of every request. She moves card lookups into a separate helper loop, gives the helper the same rulebook, and expects it to benefit from the caching that the main agent already enjoys.

That helper is a subagent, a nested agent loop that absorbs its own bulky tool results and returns one line to the parent agent. A subagent begins with a fresh prompt prefix, and no prompt cache is shared between it and the parent. The parent's cached rulebook therefore does not make the helper's requests cheaper.

Before delegating a step, she should set that cost against what the parent saves by never carrying the lookup results. Subagents pay for self-contained, bulky steps in deep loops; in short loops the extra machinery is only overhead.